**Our Claude app's eval is a year old and about to inform a prompt rewrite. How do I decide what survives?**

Read the cases, then audit all three parts (cases, runner and grader) before choosing. The result falls into one of three outcomes:

- **Trusted by both the audit and the app's owner:** use it as the starting point and reuse its grading.
- **Partly trusted, with good inputs and unreliable grading:** keep the inputs and rebuild the grading.
- **Not trusted:** treat it as one source of inputs among several.

Whichever applies, still ask where realistic inputs could come from, working down from production logs to bug reports, hand-written examples and finally synthesized cases.